**Claude Ship: automating the work that follows a pull request**

A pull request (PR) is a proposed code change that waits for review before it merges. In the familiar cycle, a developer opens one, starts on something else, returns when the review arrives, pushes a fix, waits for the review to run again, and then looks for someone to approve it. Most teams want a person to approve every change, which is easy to sustain when people write every line.

Anthropic introduced Claude Ship in beta on November 23, 2026 to address that cycle. The company explained that many developers now build with agents, that Claude writes most of the Claude Code team's own code, and that the team wanted everything after the PR to move equally fast. Its stated goal is to ship code as fast as teams write it.

Claude Ship reviews pull requests, fixes them, and decides what is ready to merge according to policies that each team sets. Teams keep control over where it runs and which changes need a person. It has three parts: Code Review, which was already generally available, and two new agents released in beta, PR Steward and Claude Approvals. Together they carry a pull request through review, fixes, and an approval decision.

The first stage belongs to Code Review. It examines a pull request in depth against the codebase through multiple lenses, collects findings, adversarially verifies them, sorts them into categories, and posts them to the PR. Each repository can be given a Quick, Standard, or Deep review level.

Anthropic attaches a warning to the product: Claude Ship uses AI and may miss bugs, security vulnerabilities, or other issues.